**Running Claude Desktop through your own cloud provider**

An organization may want model inference to go through Amazon Bedrock, Microsoft Foundry, Google Cloud's Agent Platform, or a gateway that it operates itself. Choosing one of those routes doesn't mean giving up Claude Desktop: the full experience is available, and that includes Cowork. Anthropic calls this deployment option Claude on third-party platforms.